"Claude for sales" is Anthropic's solutions page for sales teams on claude.com, and it carries the headline "More pipeline, less prep work." The page presents Claude as handling the tedious work behind every deal so that sales teams spend more time with customers. Anthropic makes two claims there about the outcome: sales reps get time back every week for customers and for closing deals, and managers get a forecast they can defend.